Jonas, a freelance developer, is connected to a client's server over a terminal and wants a quick look at which Message Batches exist. He would rather not write a program for a one-time check.

A single curl command against the Claude API does it. The List Message Batches endpoint, in the beta API reference, is `GET /v1/messages/batches`:

```bash
curl https://api.anthropic.com/v1/messages/batches \
    -H 'anthropic-version: 2026-10-21' \
    -H "Authorization: Bearer $ANTHROPIC_API_KEY"
```

The `anthropic-version` header is set to `2026-10-21`, and the API key stored in the `ANTHROPIC_API_KEY` environment variable is sent as a bearer token in the `Authorization` header. The reply is JSON whose `data` array holds the Workspace's batches, most recently created first. Since the command sets no `limit` query parameter, the page size is the default of 20.